**Walking through every telemetry destination, page by page**

When an organization's telemetry destinations don't fit on one page, the Claude API hands you a cursor for continuing. Make the first call to `GET /v1/organizations/telemetry_destinations` with no cursor at all. Read `next_page` from that response and send the value back unchanged on the following call, since the cursor is opaque. On List Telemetry Destinations, the query parameter that carries this cursor is `page`.

```bash
# First call: no cursor
curl https://api.anthropic.com/v1/organizations/telemetry_destinations \
    -H "Authorization: Bearer $ANTHROPIC_API_KEY"

# Following call: CURSOR holds next_page from the previous response
curl -G https://api.anthropic.com/v1/organizations/telemetry_destinations \
    --data-urlencode "page=$CURSOR" \
    -H "Authorization: Bearer $ANTHROPIC_API_KEY"
```